Months ago, Hana pointed Claude Code at a gateway as a weekend experiment and forgot about it. Now she wants Claude to filter large search results with a script before reading them, and her session says `it isn't offered yet through a gateway or proxy`.

The message is about Code Mode, the experimental feature in which Claude writes JavaScript to make several tool calls in one step. There are two paths.

If your administrator set up the gateway, if you need the gateway, or if you use Claude for Government, turn off Code Mode to stop seeing the line.

Otherwise, remove the gateway's settings and key, connect directly, and start a new session. Hana takes this path, and her `HTTPS_PROXY` variable can stay set. A sign-in to a Claude apps gateway needs more: remove its user settings entries and run `/logout`, which also removes saved MCP server logins and plugin secrets.